**Cookbook: cost optimization on the Claude API**

"Cost optimization on the Claude API" is an Anthropic cookbook in the form of a runnable notebook. It takes a working agent, applies the cost levers to it one at a time, and shows the cost per task after each step. A cost lever is a technique for moving a workload's spend, either without touching quality or in exchange for intelligence. The notebook is at platform.claude.com/cookbook/cost-optimization-cost-optimization.